`group_by[]` is the Usage and Cost Analytics API (beta) parameter that selects which dimensions, such as `model` or `workspace_id`, break down the results. It accepts up to five dimensions. Any dimension left out of `group_by[]` is `null` in each row's `group` object. Listing a dimension doesn't guarantee a value either: a row that has nothing to report for a grouped dimension still shows `null`, as `model` does on code execution usage.